Both ways of running Claude on Google Cloud let any Claude model handle German, Indonesian or Chinese text through the Messages API. They part ways at Managed Agents, the second API for which Claude's multilingual support (working in many languages) is listed. A team that wants that capability through Managed Agents will find it listed on Claude Models on Google Cloud (Anthropic managed). The offering whose only listed API for multilingual support is the Messages API is Claude Models on Google Cloud (Google managed).